**I figured fast mode would still meter higher after we set contract rates on our Claude apps gateway, but fast and normal requests come out at identical rates. Bug? And what about web search?**

That is the intended behavior. A `pricing.overrides` row in `gateway.yaml` replaces list price for one model on one upstream, and its rates also replace the higher fast mode rate. Fast and standard requests covered by that row meter at the same rates.

Web search is handled separately. Web-search requests stay at the $0.01 list price, times the `multiplier` in the `pricing` block. With the default multiplier of `1` that is $0.01, and with `0.85` the meter counts 85% of it.